Claude audit events can be searched and investigated side by side with an organization's other security telemetry once they follow a common security schema. Normalizing them into that schema is the job of Vega's integration, which takes in the activity feed from the Claude Compliance API and also supports detection and alerting on the results. In Claude Enterprise, that feed includes user logins, admin actions, and configuration changes, and switching the API on is reserved for the Primary Owner.